Yusuf, the on-call operator, changed a setting in his Claude apps gateway's configuration file and re-ran Terraform, but the running service behaves as before. Last week a password change took effect with no extra work.

Both results fit the gateway's AWS Terraform module (`examples/gateway/aws/terraform` in anthropics/claude-code). Terraform does not build the container image, and a `gateway.yaml` edit reaches the container only through a rebuilt image. For a config edit or a new gateway version, Yusuf reruns the build and push under a new tag, then bumps `image_tag` and applies:

```bash
docker build --platform=linux/amd64 --provenance=false \
  -f ../Dockerfile --build-arg CLAUDE_BINARY=claude --build-arg GATEWAY_CONFIG=gateway.yaml \
  -t <account-id>.dkr.ecr.us-east-1.amazonaws.com/claude-gateway:<version> ..
docker push <account-id>.dkr.ecr.us-east-1.amazonaws.com/claude-gateway:<version>
```

Secrets-only rotations are different. They roll the service without a rebuild, because the task definition stamps a hash of the managed secret values.